Worried about a web result landing far from its request, the author of a home-brewing companion wrote a function that splices two Claude responses into one. The case arises when Claude fetches a hop supplier's page and reads the fermenter's temperature through the app's own function in a single turn.

The splicing can go. On the Claude API, an exchange that mixes a server tool (`web_fetch`, run by Anthropic) with a client tool (run by the app) accumulates in `messages` like any other tool-use exchange. Later requests carry all of it, in order:

1. `assistant`: the first response, with the `server_tool_use` and `tool_use` blocks
2. `user`: the `tool_result` blocks only
3. `assistant`: the next response, which starts with the `web_fetch_tool_result`

The call and its result pair up through `tool_use_id`, so sitting in separate assistant messages is expected.